**The `@` prefix in the `ant` CLI**

In `ant`, the CLI for calling the Claude API, the `@` prefix auto-encodes binary files as base64. A YAML request passed to `ant messages create` can use it in an image source: set `type: base64`, `media_type: image/jpeg`, and `data` to the file path with `@` in front.

```bash
ant messages create <<'YAML'
model: claude-opus-5-6
max_tokens: 1024
messages:
  - role: user
    content:
      - type: image
        source:
          type: base64
          media_type: image/jpeg
          data: "@./vision-example.jpg"
      - type: text
        text: What is in the above image?
YAML
```